**How a README could turn into an agent**

A `README.md` at the repository root is harmless when you apply the whole directory: nothing identifies it as a resource, so it's skipped along with CI configuration. Pass that same file as an argument and the result changes, because Markdown with no recognizable kind defaults to a Claude API agent. An unrecognized YAML or JSON argument gets no default and fails with an error. The kind would come from a top-level `type` field, a directory like `agents/`, or a name prefix. These rules belong to `ant apply`, part of the `ant` CLI since version 1.30.0.